**Jumping to a matching bracket in Claude Code**

Moving from one bracket to its partner takes a single key for people who use vim mode in Claude Code. The same movement also combines with the `d`, `c` and `y` commands. Version 2.1.301, dated October 15, 2026, introduced it, and the key for this matching-bracket motion is `%`.